A report that appears to begin twice within one assistant turn is an expected outcome after a refusal when the Claude API request enables Resumable Messages (beta). The refusing model wrote some text, no tool result followed that text, and so the model taking over could not see it and began it anew. The earlier copy comes from the refused output. The restarted version comes after the content block that signals the handover, which is the `fallback` block.